**Reordering the search path doesn't change which program connects**

Olu manages developer laptops that already carry Git for Windows. He moves Git's folder to the front of the `PATH`, expecting Claude Desktop to use its `ssh.exe` for SSH remote sessions. It doesn't, because placing a non-Microsoft client first on the `PATH` never lets it make the connection.

With Claude Desktop 3.6556.1 or later on Windows, an administrator can instead name an OpenSSH client that isn't Microsoft's. Olu does that in machine policy (`HKLM\SOFTWARE\Policies\Claude`) by setting `sshClientPath` to the client's absolute path and `sshTransport` to `system-openssh`, after the client is installed. He names it only on the single-user laptops. The workstations in the training room, which several users share, must not get another client named.